# What HubSpot said versus what the inbox and calendar showed

The deal cleanup example for the crm-autopilot skill, part of Anthropic's Small Business plugin, compares a HubSpot deal record with recent communication. In its fictional scenario the skill gathers three things: the record for "Acme Q2 Expansion," 14 days of email threads involving the deal's contacts Sarah Lin and Ben Rivera, and calendar events over those same days. The user names the deal outright, which removes any need for deal resolution, so the skill only has to check whether the people on those emails and meetings are on the deal and in HubSpot.

| Item | HubSpot record | Email or calendar evidence | Result |
|---|---|---|---|
| Last activity | `notes_last_updated` 22 days ago | Unlogged Apr 18 email and Apr 20 meeting | Propose logging both as deal activities |
| Next step | "send pricing" | Apr 18 email shows pricing sent and confirmed | Propose `hs_next_step`: "send pricing" → "wait for legal review sign-off" |
| Close date | May 15 | Sarah wrote "should be mid-June" | Propose `closedate`: May 15 → June 15 |
| Amount | USD 18K | 50 seats at USD 360 = USD 18K | No action |
| Contacts | Sarah and Ben | Maria Chen attended the Apr 20 meeting but is not on the deal or in HubSpot | Propose creating and associating the contact |

The two field changes share a format: the HubSpot property is named, the current and proposed values appear next to each other, and the supporting email is cited. The amount stays as it is because record and email agree. The new contact is not handled as a separate request; its creation joins the same approval cycle as the other proposed changes.